`client.user_profiles` is the Python SDK namespace to call for Claude Platform user profiles when you need `enforcement_status` and `enforcement_actions`. Avoid `client.beta.user_profiles` and its counterparts, such as `ant beta:user-profiles`: some releases of the beta namespace add a user profiles beta to the `anthropic-beta` header on their own, which hides those fields. The non-beta equivalents are:

| SDK or tool | Call |
| --- | --- |
| TypeScript | `client.userProfiles` |
| C#, Go | `client.UserProfiles` |
| Java | `client.userProfiles()` |
| PHP | `$client->userProfiles` |
| Rust | `client.user_profiles()` |
| CLI | `ant user-profiles` |